Whether the library can verify ES256 is the first question after an ID token from the Sign in with Claude beta arrives with an algorithm the library did not expect. If it can and merely expects RS256, change the library's or service's setting to ES256 and stop there. If it cannot, the next choice is switching the app itself to RS256. Last in the order, for apps where no library picks the signing key, is verifying the signature yourself.